The output template of `/runbook`, a skill in Anthropic's Operations plugin, opens with a header and then a Purpose section:

```markdown
## Runbook: [Task Name]
**Owner:** [Team/Person] | **Frequency:** [Daily/Weekly/Monthly/As Needed]
**Last Updated:** [Date] | **Last Run:** [Date]

### Purpose
[What this runbook accomplishes and when to use it]
```

The header names the task, the team or person who owns it, how often it runs, and two dates: when the runbook was last updated and when it was last run.